Getting a React app built with Vite to run behind Domino's reverse proxy touches several topics: setting up `app.sh`, configuring the port, and handling the base path of a single-page application (SPA). The Domino Data Lab plugin in the Claude marketplace groups these subjects, along with CI/CD, in one component for deploying web applications to Domino Data Lab. That component is `domino-apps`.